**I want the smallest possible permissions for a script that only inspects Claude Tag settings. Does it need more than read access?**

It doesn't. An audit needs only the `read:claude_tag` scope, on an Enterprise Admin API key. Put that key in the `ANTHROPIC_API_KEY` environment variable and the Python SDK client can be built with no arguments:

```python
client = anthropic.Anthropic()

channel = client.beta.organization.claude_tag.slack_channels.retrieve(
    "slch_011CZkZmRt4vNq8sHbYw2KdX",
    include_inherited=True,
)
```

That scope is enough for the audit's reads, such as Slack channel and workspace settings and the places where Bundles (named sets of access) are attached. The Claude Tag API is in beta and available to Claude Enterprise organizations only.